A reply breaks off in a very long conversation, even though the Claude API accepted the request. This can happen when the input and `max_tokens` add up to more than the context window: the request goes through, and generation runs until it meets the limit. Measuring the conversation beforehand with token counting shows its size. The `stop_reason` that identifies this ending is `model_context_window_exceeded`.